**Callback port 3118 and the Slack connection in Claude Code**

Port `3118` is the `callbackPort` value in the OAuth settings that connect Claude Code to Slack's MCP server. It sits beside `"clientId": "1601185624273.8899143856786"` in an `oauth` block, inside a server entry called `slack` whose `type` is `http` and whose `url` is `https://mcp.slack.com/mcp`:

```json
{
  "mcpServers": {
    "slack": {
      "type": "http",
      "url": "https://mcp.slack.com/mcp",
      "oauth": {
        "clientId": "1601185624273.8899143856786",
        "callbackPort": 3118
      }
    }
  }
}
```

These values make up the `.mcp.json` file of the Slack plugin.